**Connecting a self-managed GitLab instance to Claude Tag**

When GitLab runs on an organization's own host, pasting the token into Claude Tag's GitLab connector form is not the whole job, because the form's preset host is `gitlab.com`. The instance's hostname has to be entered as well. An admin does this while adding the connector, by opening the **Advanced** tab of the form, where the hostname goes in the field called **Allowed websites**.